Claude Cowork, Anthropic's desktop application, connects to document management systems through MCP (Model Context Protocol) connectors. Anthropic's Claude for legal adoption roadmap names iManage, NetDocuments, and Box and says that more systems are covered. Each connector authenticates as the end user and respects entitlements at the matter and folder level. As a result, Cowork sees only what that user already has access to.